**Troubleshooting the `webhook.ts` channel example in Claude Code**

`webhook.ts` is an example channel, an MCP server that pushes events into a Claude Code session. It offers a `reply` tool and relays permission prompts to a `/events` SSE stream. Channels are in research preview, and Team and Enterprise organizations must explicitly enable them.

**Nothing answers on port 8788.** Claude Code spawns the server, so check how the session started. A local server named `webhook` loads with the development flag: `claude --dangerously-load-development-channels server:webhook`. The listener is a `Bun.serve` call with `port: 8788` and `hostname: '127.0.0.1'`.

**The `/events` stream closes during quiet periods.** Confirm that `idleTimeout: 0` is still in the `Bun.serve` options. That setting keeps idle SSE streams open.

**A request gets 403.** The server refuses any request carrying an `Origin` header, and any whose `Host` is neither `localhost` nor `127.0.0.1`. This is deliberate: a web page on your machine can reach the port, browsers add `Origin` on a POST or cross-site read, and DNS rebinding produces a non-local `Host`. A POST also gets 403 unless its `X-Sender` header is `dev`.

**No permission dialog ever opens.** The session may be in auto mode, where the classifier decides the `reply` call and leaves nothing for the remote side to approve. Press `Shift+Tab` until the status bar shows `⏸ manual mode on`.

**Claude listed files without asking.** That is expected for the test message "list the files in this directory", since a read-only listing needs no approval. The prompt to wait for is `mcp__webhook__reply`. Its dialog opens in the Claude Code terminal, and the prompt with a five-letter ID reaches `/events` shortly afterward.